**Length limits on a vault's new name**

A new name for a Managed Agents vault (the beta object that holds credentials for agents in sessions) has to be between 1 and 255 characters long, so an empty string falls below the minimum and a 256-character string exceeds the maximum. On the Claude API, that name is sent to `POST /v1/vaults/{vault_id}`, the Update a Vault endpoint, in the `display_name` field of the body. The field may be left out, and it accepts either a string or null.